**Spotting a cut-off block in a beta stream (Anthropic Python SDK)**

When a streamed block is cut off and `resumption` is turned on, the Anthropic Python SDK signals it at the point where the block stops. Since version 2.25.0, dated 2026-12-22, its streaming handles both incomplete blocks and replayed output. A stream handler should therefore expect one more possible type in the `content_block` field of the beta `content_block_stop` event. That extra type is `BetaIncompleteContentBlock`. Resumption itself is a beta, used by sending `resumption-2026-10-08`.